Publishers who want to know how widely their connector is adopted, how often it produces errors and what its latency looks like across Claude products have a tool for that purpose. On June 8, 2026, a Claude changelog entry from Anthropic introduced a dashboard, in public beta, for connectors published in the Claude connector directory. Publishing a connector there is the condition for receiving this connector dashboard, which is offered on Team and Enterprise plans.